Ingrid is comparing vendors and asks Claude Code to read several pricing pages. One attempt shows only `The site refused Claude's visit`, and she wants more detail than that single line.

The line comes from WebFetch, the Claude Code tool that fetches web pages. Pressing `Ctrl+O` in the terminal displays the full result that Claude received, so Ingrid can read it for herself.

The same shortcut works for these other WebFetch messages:

- `The site's rules don't let Claude read this page`
- `The site says this page doesn't exist`
- `The site may be down, or Claude can't read this page's format`
- `Too many requests right now`
- `Something went wrong on our side, not on the site's`

Ingrid presses `Ctrl+O`, reads the complete result, and decides from there whether to try a different page.